A game developer is composing a long Claude Code prompt with a pasted log and a screenshot when she realizes she must ask something else first. Her workaround is to copy the text into a scratch file and attach the image again later.

In Claude Code v2.1.292 or later, she can clear the draft with `Ctrl+C` while nothing is running, send her other message or command, and then press `Up` to step back to the cleared draft. Claude Code keeps the ten most recent cleared drafts for the current session, together with their pasted text and images, so the log and screenshot come back too.

The storage has limits. It holds only the last ten cleared drafts, it belongs to the current session, and Claude Code discards the drafts when she exits.